A backgrounded `--agent` session is a Claude Code session that uses a particular agent and has been moved to the background. In v2.1.216, resuming or restarting one began restoring the agent's system prompt and tool restrictions. Claude Code searched the session's own directory for the agent first, when that workspace is trusted. If the agent no longer exists, the session continued with the default tools and system prompt and opened with a visible warning, instead of silently reverting to the default agent.